**`!` shell lines with piped arguments in Claude Code 2.1.348**

`!` shell lines in Claude Code skills and commands are treated differently in `claude -p` and piped runs as of version 2.1.348. When such a line uses piped arguments that go beyond one plain word, it is left for Claude to run. The Claude Code changelog advises users to "pass arguments you trust in the prompt instead".